**`COMPOSE_PROJECT_NAME` and `COMPOSE_FILE`**

`COMPOSE_PROJECT_NAME` is the variable to export when a Docker Compose stack of self-hosted Claude Managed Agents has a custom project name and is about to be upgraded. `COMPOSE_FILE` covers a different case, a stack that uses extra Compose files. Its value must name all of them, `docker-compose.yml` and any `docker-compose.override.yml` included:

```bash
export COMPOSE_FILE=docker-compose.yml:docker-compose.egress.yml
```

Set whichever applies in the terminal where you run Compose commands.